A bootcamp instructor notices that her students run almost anything labeled as a helper for their AI editor, especially when it arrives through social media. The safeguard that fits is the consent dialog in SEP-1024, a Final Model Context Protocol (MCP) proposal created 2025-07-22 for clients that install local MCP servers in one click. SEP-1024 says the dialog counters social engineering by forcing users to review a command consciously before it executes: the whole command and its arguments are displayed, and approval takes an affirmative action such as a button click or checkbox. She should teach students to read that text before approving. She should also tell them that advanced attackers may obfuscate commands so they look legitimate, a risk SEP-1024 lists as remaining. Authoritative requirements live in the current MCP specification, since SEP-1024 is kept as a historical record.